While tuning an agent that builds lesson plans for teachers, a developer wants to read the guidance it gets from a second model, to see whether his prompts leave gaps. His agent runs on `claude-sonnet-5-6`.

In Claude Managed Agents (beta), that second model is the advisor, which the primary thread consults mid-turn. Readable advice needs a plaintext advisor such as `claude-opus-4-8`. That choice is valid only when the agent's own model is `claude-opus-4-8` or below.

Agents on Claude Opus 5 and later, Claude Sonnet 5.5 and later, Claude Fable 5.2, Claude Mythos 5.2, Claude Fable 5.1 or Claude Mythos 5.1 can pair only with redacted advisors, whose advice the agent reads server-side while the client sees `[{"type": "redacted"}]`. His Claude Sonnet 5.6 agent is in that group, so he cannot read the advice. Seeing it would require moving the agent to `claude-opus-4-8` or below with a plaintext advisor.